On Claude Fable 5.1, `effort` is the control for thinking depth. The model has exactly one thinking mode, adaptive thinking, which is always on and leaves the decision about how much to think to the model, steered by the effort level. Extended thinking, the manual mode configured with `budget_tokens`, belongs to earlier Claude models and is not a mode of Claude Fable 5.1. On the Claude API, `effort` defaults to `high` for this model.